# Questions and answers: who leads the Model Context Protocol?

**Who are the Lead Maintainers of MCP?**
David Soria Parra and Den Delimarsky are the current Lead Maintainers of the Model Context Protocol (MCP), the role with final decision authority.

**Who are the Core Maintainers?**
Six people are currently listed in this role, which drives overall project direction: Peter Alexander, Caitie McCaffrey, Kurtis Van Gent, Clare Liguori, Paul Carleton and Nick Cooper.

**What is Justin Spahr-Summers's role?**
Justin Spahr-Summers is a co-inventor of MCP and is listed as Lead Maintainer Emeritus.

**Who else has emeritus status?**
The Core Maintainers Emeritus are Basil Hosmer, Che Liu and Nick Aldridge.

**Do maintainers represent their companies?**
No. MCP gives membership in its maintainer groups to individuals, and that membership belongs to the person rather than the employer. It is earned on merit, after someone has shown expertise and alignment with MCP's direction.

**Does a maintainer serve for a fixed period?**
Membership has no term limit.

**What do Lead and Core Maintainers answer for?**
Their responsibility spans every aspect of MCP: documentation, issues, suggestions for content and all other parts under https://github.com/modelcontextprotocol.

**How does a Maintainer's responsibility differ?**
A Maintainer covers documentation, issues and content suggestions within one area of the project. Taking part in general maintenance across MCP projects is encouraged beyond that.